**`ant apply` prints a 404 against my self-hosted Claude Managed Agents server**

*Ran `ant apply --yes quickstart-agent.md`. Got "could not determine the organization and workspace" plus a 404. Bad key? Wrong URL?*

That message is expected when the `ant` CLI targets your own server. The command prints the `could not determine the organization and workspace` warning with its `404` error first, and afterward it goes on to create the agent from your Markdown file. The warning by itself calls for no fix.

To see the result, look the agent up by the name in its front matter. For an agent named `Quickstart agent`, this prints the ID:

```bash
ant beta:agents list --format raw \
  --transform 'data.#(name=="Quickstart agent").id' --raw-output
```